**JSON that comes back without its opening brace**

A reply from the legacy Claude Haiku 4.5 that begins with `"athletes":[` rather than `{` is expected when the request itself supplied the brace in a closing assistant message. Prepending the missing character and trimming at the final "}" yields parseable JSON:

```python
import json

json.loads("{" + message[: message.rfind("}") + 1])
```

Here `message` is the reply text in Python. The step follows from assistant-message prefill, which no model other than Claude Haiku 4.5 accepts and which produces a 400 on current models such as Claude Haiku 5.5.